After a machine had been off for days, agent view (`claude agents`, research preview) in Claude Code before v2.1.248 sorted long-dead background sessions to the top as fresh failures, and a single `Enter` pulled a weeks-old conversation into the foreground. Version 2.1.248 treated these differently when two things held: the session hadn't been waiting on the user's input, and it was found dead over 48 hours past its last activity. `Enter` then asked for confirmation before resuming, and the row showed as stopped with `ended while the background service was off`.